**The connection dropped mid-refresh: what now?**

An app can't tell whether a refresh went through when the network fails before a reply arrives. Signing in with Claude (beta) treats that silence like a 429 or 5xx status: try again with the `refresh_token` from the first attempt, and honor the full wait in a `retry-after` header if there is one. Should the first attempt turn out to have succeeded, a fresh sign-in by the person is required. The error that signals this is `invalid_grant`.